**Keeping the goal honest in /math-proof:siege**

The math-proof plugin in Anthropic's claude-plugins-official repository includes /math-proof:siege, a Claude Code skill that attacks one hard mathematics problem in rounds. A judge sub-agent writes questions, called queries, for independent workers and keeps a numbered ledger of claims marked PROVED, REFUTED or OPEN. The headline claim carries the tag [GOAL], and an [AUDIT] line records that a separate verify query checked a complete written proof.

The judge's instructions for each round, the plan brief, forbid trading the goal for a weaker one merely because it is proving hard. If the goal stays out of reach, the proof-writing steps present whatever was established toward it as it stands. The one permitted retreat is a return to a goal that was already proved, after the judge raised the goal to a stronger statement that then stalled.

Such a return has a fixed form. The judge writes a "PROVED: [GOAL] …" line citing the earlier entry as "entry N" or "#N" and places it after every other [GOAL] line in the round's block, which makes it the newest. Beneath it the certifications are re-stated as [AUDIT] lines, each giving its verify query's locator and the number of the new line. When the re-stated goal cites the earlier entry, a single [AUDIT] line is enough; otherwise two are needed, from separate queries. The step that comes back writes no queries apart from any verify queries the audit rule still demands for that goal, so at most one audit wave runs before the conclusion.

Results that are stronger than the goal or go further, but that the judge never adopts as the goal, remain ordinary PROVED or OPEN ledger lines. Their place in the proof is the "Other routes" section.